**I'm new to Terraform. We already have an RBAC group in our Anthropic organization. How do I get Terraform to manage that one instead of making another?**

Import it. The Anthropic Terraform provider supports importing an existing RBAC Group into its `anthropic_beta_rbac_group` resource, and the group is identified by its ID. The provider's documentation shows this with the `terraform import` command:

```shell
terraform import anthropic_beta_rbac_group.example_beta_rbac_group '<rbac_group_id>'
```

The first argument is the resource address, made of the resource type and the example's local label, `example_beta_rbac_group`. Replace `<rbac_group_id>` with the ID of your group, and use the ID rather than the group's name. The provider is public beta software, so later breaking changes may require configuration updates.